Hobby genealogists write long, winding messages to a family-tree website, and some are odd, such as a request to untangle two merged trees while also pausing a subscription. The developer of the site's Claude API ticket router has two worries. Strange tickets may go astray, and a tight token budget may force much shorter inputs.

Each worry maps to a suggested success criterion for Claude ticket routing. Edge case handling covers unusual or complex tickets: collect them into a test set, measure routing accuracy on it, and aim for at least 80 percent. Prompt efficiency applies in situations where minimizing token count is crucial. To test it, measure routing accuracy while varying how much context Claude receives. The goal is at least 90 percent when the input is nothing more than the ticket title and a brief description.